**`mcp_resource_to_content`**

`mcp_resource_to_content` converts a Model Context Protocol (MCP) resource into content for a Claude API message. It lives in `anthropic.lib.tools.mcp` in the Anthropic Python SDK (Python 3.10+, `pip install anthropic[mcp]`). Its result goes in a user message's `content` list next to a text block. Here `mcp_client` is an initialized MCP `ClientSession` and `client` is an `AsyncAnthropic` client.

```python
from anthropic.lib.tools.mcp import mcp_resource_to_content

resource = await mcp_client.read_resource(uri="file:///path/to/doc.txt")
response = await client.beta.messages.create(
    model="claude-sonnet-5-6",
    max_tokens=1024,
    messages=[{
        "role": "user",
        "content": [
            mcp_resource_to_content(resource),
            {"type": "text", "text": "Summarize this document"},
        ],
    }],
)
```